Outside engineering, two AI agent use cases ranked among those with the highest impact: data analysis and report generation, at 60%, and internal process automation, at 48%. Research and reporting figured in future plans, with 56% of organizations intending to implement agents for it over the following year. All three numbers come from the Anthropic and Material survey behind the 2026 State of AI Agents Report, summarized on December 9, 2025.